**Format prefills and their migration path**

A format prefill was a partial assistant message that constrained Claude to a structure such as JSON or YAML. Claude 4.6 and later models and Claude Mythos Preview return a 400 error when the last assistant turn is prefilled, so the structure has to come from elsewhere. The first thing to try is a plain request: tell the model which structure to produce. These newer models can reliably match complex schemas when instructed, particularly with retries in place. Structured outputs, the feature designed specifically to make responses follow a given schema, is the dedicated replacement.